**Tool runner or hand-written handling: when does each make sense?**

*I've shipped a few agents on other stacks and I'm moving one to the Claude API. I see people parsing `tool_use` blocks by hand, and others letting the SDK do it. How do I choose?*

Decide by how much control you need over execution. A `tool_use` block is Claude's request to call one of your tools. Something on your side has to run that tool and reply with a `tool_result` block, and that reply is also where errors get reported. The SDK's tool runner does both jobs for you: it runs the tools and sends the results. Write the handling yourself when you need custom control over how tools execute. Without that need, use the tool runner.